**Q: Our planning export and our production export don't always spell part numbers the same way. Running overnight with nobody around, how does morning-plant-pulse handle that?**

The skill, from the Claude for Manufacturing plugin, neither drops the row nor joins it silently. It shows the plan-versus-output variance labelled provisional, prints both spellings verbatim, and lists each normalization it relied on (each rule treating two spellings as one part) as "proposed, awaiting approval." Whoever reads the page accepts or rejects it. Normalizations already on the plant profile's `### Approved normalizations` list are used as they stand. Each overnight run rebuilds the dataset, so that list is what carries an approval from one night to the next.